**Which tools in the CNA TAIWAN NEWS connector deal with news articles? I want the exact names.**

The 中央社新聞 CNA TAIWAN NEWS connector, listed in the Claude marketplace, has four news tools, and each name begins with `cna-news-`:

- `cna-news-latest-category`
- `cna-news-latest-newslist`
- `cna-news-qsearch`
- `cna-news-single`

These are four of the 18 tools that the connector lists. The listing gives their names without individual descriptions. The connector as a whole lets Claude query the proprietary database of Taiwan's CNA (中央社) so that answers can be traced to original news articles, and it requires an active account.